**New here. Besides `SKILL.md`, what kinds of files can I pack into an Agent Skill?**

Bundled material in an Agent Skill, known as Level 3 content because it loads as needed after the metadata and the main instructions, falls into three categories:

- **Instructions:** extra Markdown files, such as `FORMS.md` or `REFERENCE.md`, that carry specialized guidance and workflows.
- **Code:** executable scripts, such as `fill_form.py` or `validate.py`, which Claude runs using bash.
- **Resources:** reference materials such as database schemas, API documentation, templates or examples.

One Skill can mix all three. A form-handling Skill could include a Markdown guide to filling forms, a script that performs the fill, and some example documents for reference, with Claude reaching for each file only when it is referenced.